Multilingual support means two things on Claude Platform. Claude works in many languages, and its performance in them is strong relative to English. English serves as the point of comparison in that statement. For a developer, the feature is relevant whenever prompts, documents or replies are written in a language other than English, as in a travel assistant with users from many countries.